**Changing the exit condition when switching to a thread stream**

Code adapted from a session-level reader in Claude Managed Agents (beta) breaks on `session.status_idle`. A reader attached to one thread of a multiagent session cares about a narrower moment: that thread's turn has completed and the thread has gone idle. The platform emits a dedicated event at that point, `session.thread_status_idle`, and the Python thread loop exits on it.

```python
for event in stream:
    if event.type == "session.thread_status_idle":
        break
```